**Q: I assumed creating a Claude Platform user profile is idempotent on `reference_id`, so I planned to call create every time a customer clicks our Linked billing button. Fine?**

No, that plan would leave you with duplicates. Every create request makes a new user profile, even when you send the same `reference_id`, which is your own ID for the customer. Repeating the call doesn't hand back the earlier profile. For the Linked billing beta, create the profile a single time, take the `id` from the response (something like `uprof_01HV9Z`), and store it with the customer's record. On each later click, read the stored ID and send it as `user_profile_id` in the pushed authorization request that starts the approval.